**Following a state file through a multi-command workflow**

A workflow spread over several Claude Code slash commands can be tested by tracking its state file. After `/workflow-init`, the file should exist. After `/workflow-step2`, it should have been read and step 2 executed. Once `/workflow-complete` has run, the file should be cleaned up. These three checks make up the Command Sequence scenario, listed as Scenario 2 of Level 7 (Integration Testing) in the testing-strategies reference of plugin-dev's command-development skill.

```bash
> /workflow-init
> /workflow-step2
> /workflow-complete
```